**Which using directives does C# streaming with an aggregator need?**

*Beginner question, sorry. I want to stream from the Claude API in C# and collect the result with `MessageContentAggregator`. What goes at the top of my file?*

Import three namespaces: `Anthropic`, `Anthropic.Helpers` and `Anthropic.Models.Messages`. With those in place, the Claude API C# SDK pattern that collects stream events and produces a final `Message` looks like this, given a `client` and a `MessageCreateParams` named `parameters`:

```csharp
using Anthropic;
using Anthropic.Helpers;
using Anthropic.Models.Messages;

var aggregator = new MessageContentAggregator();
await foreach (RawMessageStreamEvent streamEvent in client.Messages.CreateStreaming(parameters).CollectAsync(aggregator))
{
    // handle each event
}
Message message = aggregator.Message();
```

This version targets `client.Messages`. Streams from `client.Beta.Messages` use `BetaMessageContentAggregator`.